A user of Claude for iOS who opens the side menu and sees no gear should look at the bottom left for their own initials or photo, because the same control can appear in any of those three forms. Tapping whichever one is displayed brings up Settings, the screen that a person passes through when upgrading to Claude Pro.